A quality manager reviewing the morning figures sees a record with some activity missing, while a separate nonconformance report shows that the activity did happen. He wants to be sure nobody signs it off as clean.

The claude-for-manufacturing plugin in anthropics/claude-plugins-official handles this through a column in its consolidated dataset contract, the definition of the joined workbook that its data-dependent skills read. The column `contradicted_by` is set only on a mismatch class 6 row. It names the system file and record showing that the missing activity took place, for example `quality_ncrs.csv NCR-2026-0141`, and is null otherwise.

When `contradicted_by` is set, the consuming skill treats the record as an exception, described as "one-sided, contradicted by" the named record. It never reports that record as "Checked, nothing wrong". The manager therefore sees both the gap and the evidence against it.